The scverse quality control (QC) guidelines in the single-cell-rna-qc skill, part of the bio-research plugin in Anthropic's knowledge-work-plugins repository, set a rule for gene filtering in single-cell RNA-seq data. Once cells have been filtered, they recommend removing every gene detected in fewer than 20 cells. The number 20 was chosen to balance noise reduction with information retention. The guidelines name one trade-off: very rare markers may be lost. For studies of rare populations they suggest changing the cutoff to 10 cells.